**Q: My server got marked as deleted in the MCP Registry and I'm sure it's a mistake. How do I contest it?**

Appeal by opening an issue on the GitHub repository of the official Model Context Protocol (MCP) Registry, https://github.com/modelcontextprotocol/registry. Include two things: the name of the server, and why you believe it doesn't meet the criteria for removal. Those criteria are illegal content, malware, spam and non-functioning servers, so your explanation should address them. For example, if your server works but has bugs, you can point out that low-quality or buggy servers are not removed under the policy. For questions about content on a subregistry, contact that subregistry directly.